**Letting agents find workflow guides on their own**

Hana runs a publishing team's Model Context Protocol (MCP) server, which holds style-editing and fact-checking guides. Today she emails the guides' addresses to each editor, who pastes them into chats by hand. She wants agents to come across the guides without her help.

The MCP Skills Extension (SEP-2640, created 2026-04-23) serves such guides as skills: directories with a `SKILL.md`, each addressed by a URI. Direct reading by URI always works, and two discovery mechanisms sit on top of it:

1. **Enumeration:** the `skills/list` method returns the skills that the server serves. Every server declaring the extension implements it.
2. **A pointer from the server's instructions:** this one is optional, and lets the server mention a skill's URI in its `instructions` field.

Hana must build the first and may add the second. Because SEP-2640 is a Final, historical record, the current MCP specification governs any later changes.